An instructional designer at a nursing college is about to ask Claude for an ambitious study app: two diagram views, filters by body system, tabbed information panels and sound feedback, all working together. She wants these pieces designed as one coherent whole instead of bolted on one after another.

For complex apps with many components, Claude offers a setting worth changing before sending the prompt. She opens Claude's model menu and raises the effort level. If the model she is using has a thinking toggle, turning thinking on is the alternative. Either one lets Claude plan the app's architecture before it starts building.

This step is optional and aimed at complex multi-component apps like hers. Not every model has a thinking toggle, so she uses whichever control her chosen model shows.